**What sits underneath a Claude project**

Projects, in public beta on the Pro, Max, Ultra, Team, and Enterprise plans, give you one ongoing conversation in which Claude coordinates a stream of related work. You describe what needs doing, and Claude starts a thread for each task. Anthropic laid out its reasons for this shape in the launch announcement "Projects redesigned: from folder to conversation" (https://claude.com/blog/projects-redesigned), which explains why a project became a conversation with Claude. The earlier kind, now called classic projects, groups conversations and reference files in claude.ai chat and Cowork and has no threads.

A project relies on several existing parts of Claude Code. The first is the cloud session. A thread is a Claude Code cloud session unless you let Claude run it on your computer, which is why a cloud thread keeps going after you close your laptop. Because the cloud session is what does the work, the GitHub access options of Claude Code in the cloud and its auto-fix on pull requests are part of how a cloud thread operates.

The second part is the cloud environment, the configuration that determines what cloud threads can reach on the network. When a project's cloud threads need different network access, the environment is the thing to change.

The third part is scheduled tasks, the Claude Code feature for automating work. Claude can create scheduled tasks from a project. Those tasks belong to that feature, so its schedules, triggers, and management apply to them as well.